**My loop waits for a Claude batch to report "completed" and it just spins forever. What am I getting wrong?**

The string. A Claude Message Batch is complete when its `processing_status` equals `"ended"`. Compare against that value, re-fetch the batch with `retrieve` on each pass, and pause between checks. In TypeScript, with `client` from `new Anthropic()` and `messageBatch` returned by `client.messages.batches.create()`:

```typescript
let batch;
while (true) {
  batch = await client.messages.batches.retrieve(messageBatch.id);
  if (batch.processing_status === "ended") break;
  console.log(`Still processing: ${batch.request_counts.processing}`);
  await new Promise((resolve) => setTimeout(resolve, 60_000));
}
```

The `60_000` is milliseconds, so the loop checks once a minute, and `request_counts.processing` gives you a number to log while you wait.